Sofia's legal-research agent splits work into separate lines of activity, and she wants her interface to add a row whenever a new one appears. Her workaround scans the agent's reply text for phrases about delegating, which misses many cases.

Claude Managed Agents on Amazon Bedrock (beta API) reports this directly. When a child thread is created, the session emits a `session.thread_created` event. The event is written to the output stream of the parent thread, so that clients observing the session see the child being created. To review past creations, Sofia filters the List Events endpoint by that type:

```
GET /anthropic/v1/sessions/{session_id}/events?types[]=session.thread_created
```

Results come back in chronological order by default, so she adds one row per returned event and removes the text scanning.